# The Claude Agent SDK's path from internal tool to agent framework

The README of the `claude_agent_sdk` directory in anthropics/claude-cookbooks tells the SDK's history as a sequence of stages without dates. The judgments below are the README's own.

**Stage 1: an internal tool.** Anthropic engineers originally built the SDK for themselves, to accelerate development workflows.

**Stage 2: public release.** Making the SDK public revealed what the README calls "unexpected potential".

**Stage 3: use beyond coding.** After the release of the Claude Agent SDK and its GitHub integration, developers started applying it to five kinds of agent:

- research agents, which gather and synthesize information across multiple sources;
- data analysis agents, which explore datasets and generate insights;
- workflow automation agents, which handle repetitive business processes;
- monitoring and observability agents, which watch systems and respond to issues;
- content generation agents, which create and refine various types of content.

**Stage 4: an unplanned framework.** The SDK had "inadvertently become an effective agent-building framework". An architecture designed to cope with the complexity of software development turned out to be well suited to general-purpose agent creation.

The README sets this history against its view of Claude Code. It counts Claude Code among Anthropic's most successful products, but not just for state-of-the-art coding. The true breakthrough, it says, is more fundamental: "Claude is exceptionally good at agentic work". It describes Claude Code as the closest thing to a "bare metal" harness for that raw agentic power, meaning a minimal yet complete interface with the least possible overhead.